Writing a thin HTTP client by hand, Oluwaseun has reached the call that hides finished memory-cleanup jobs from his team's list. He has the URL and method, and now wants to know which headers his wrapper should let callers set.

The call is Archive a Dream, `POST /v1/dreams/{dream_id}/archive`, part of the Claude API's Dreams API in research preview. A dream is an asynchronous job that rewrites a memory store in reorganized form. The endpoint accepts three optional headers: `anthropic-version`, a string; `anthropic-beta`, an array of AnthropicBeta values; and `anthropic-workspace-id`, a string. The example requests for this endpoint send these two values:

```
anthropic-version: 2026-10-21
anthropic-beta: dreaming-2026-04-21
```

Oluwaseun can use those as his wrapper's defaults and expose `anthropic-workspace-id` as an optional argument. The Claude Platform on AWS example sets that header as well.